**`Shift+Tab` to restore background code in Code Mode**

`Shift+Tab` is the first thing to try when Claude waits for Code Mode code in a Claude Code session that first started in auto or `bypassPermissions` mode. Code Mode is the experimental feature in which Claude writes JavaScript that makes tool calls. Press the keys until the session is back in the permission mode it began in. If Claude keeps waiting, exit and run this command with Code Mode on:

```bash
claude --continue --permission-mode auto
```